A pretrained language model can be trained further so that its behavior matches what people prefer, for example carrying out instructions more effectively or conversing the way a chatbot does. Claude, the AI assistant built by Anthropic, went through training of this kind to become more helpful. The technique is called reinforcement learning from human feedback, abbreviated RLHF.